**Cyber Verification Program access on Team plans**

On Claude Team plans, Cyber Verification Program (CVP) access applies to the entire organization. There is no way to limit it to internal work, unlike in Claude Console, where it is assigned to individual workspaces. An organization with CVP access must not serve customers until Anthropic has approved the service or product in question for external use.